**How the Brand Voice plugin turns five factors into one score**

Brand Voice is a Tribe AI plugin for Claude Cowork. Its discover-brand skill searches a company's platforms for brand material, such as style guides, templates and call transcripts, and ranks each item it finds. Every discovered source is scored on five factors, in order of priority: recency, explicitness, authority, specificity and cross-source consistency.

Specificity comes fourth and carries 15% of the weight. It rests on the principle that detailed, actionable guidance outranks vague principles. A specific rule with an example, such as "Use 'platform' not 'tool'", earns 1.0. A detailed guideline, such as "Tone should be warm but professional", earns 0.7. A general principle like "Be authentic" earns 0.4, and abstract values alone, like "We believe in innovation", earn 0.2.

Cross-Source Consistency is fifth, at 10%, and rewards corroboration. An element found in 3 or more independent sources scores 1.0, one found in 2 independent sources scores 0.7, and one found in 1 source only scores 0.4. An element that another source contradicts falls to 0.1.

The five factor scores are combined as a weighted sum:

```
final_score = (recency × 0.30) + (explicitness × 0.25) + (authority × 0.20)
            + (specificity × 0.15) + (consistency × 0.10)
```

Each source also belongs to one of five categories (AUTHORITATIVE, OPERATIONAL, CONVERSATIONAL, CONTEXTUAL or STALE), and each category has a trust weight. The weighted sum is multiplied by that weight to give the score used for ranking:

```
ranked_score = final_score × category_trust_weight
```

Specificity and consistency together therefore account for 25% of `final_score`, and the trust weight scales the whole sum afterwards.